**Q: I'm a bit skeptical of example runs in repos. In the single-agent-loop-kit as-tool run, I assume Claude Code could just peek at the answer key or copy the earlier example?**

It did not see either. In the 2026-10-09 as-tool run of the support-desk example in anthropics/single-agent-loop-kit, the run's README states that Claude Code did not see `ANSWER-KEY.md`, `single_loop/` or the first example run. Claude Code did the work from the kit's runbook prompt, with one difference. The person asked for a single change, `diagnostics` called as a tool (step 4 of the runbook), instead of the returns fold, which was the change scored in the first example run.